A game studio uses Claude Platform on AWS to draft character dialogue. Its platform lead wanted contractors unable to remove anything, so she attached an IAM policy denying `aws-external-anthropic:Delete*`. A contractor with otherwise broad permissions then archived a workspace that the writers still used.

The deny rule never applied. Workspaces on Claude Platform on AWS cannot be hard-deleted; archiving is the only option, and its action is `ArchiveWorkspace` (`POST /v1/organizations/workspaces/{id}/archive`). Since that name starts with `Archive`, a `Delete*` pattern passes over it.

Three actions write under `/v1/organizations/workspaces`, and closing off all writes means denying each one:

```text
aws-external-anthropic:CreateWorkspace
aws-external-anthropic:UpdateWorkspace
aws-external-anthropic:ArchiveWorkspace
```

With these denied, contractors cannot add, alter or archive workspaces. The read actions `GetWorkspace` and `ListWorkspaces` are untouched by the list.